Crunchbase MCP is Crunchbase's listing in the Claude marketplace, found at claude.com/marketplace/plugins/crunchbase-mcp. It brings private market data and predictive signals into the AI tools and agents a person already uses. According to the listing, it provides access to company data, market signals and forward-looking predictions, which can be used to research organizations, compare their performance and uncover emerging trends. Crunchbase summarizes it as "Trusted private market intelligence, right inside your conversation."